# Troubleshooting: a 400 from a `multiagent` configuration

**Applies to:** CreateAgent in Claude Managed Agents (beta header `managed-agents-2026-04-01`), with a `multiagent` field of type `multiagent_20261001`.

**Symptom.** The request returns a 400 when it carries this field:

```json
"multiagent": {
  "type": "multiagent_20261001",
  "subagents": {
    "type": "enabled",
    "predefined_agents": [],
    "inline_agents": { "type": "disabled" }
  }
}
```

**Cause.** An enabled `subagents` member has two optional settings, and an enabled `workflows` member has the same two. The first, `predefined_agents`, is a list of agents named in advance. The second, `inline_agents`, is `{"type": "enabled"}` by default and can be set to `{"type": "disabled"}`. Disabling `inline_agents` while the list is empty is rejected with a 400.

**Fix.** Either remove the `inline_agents` line so the default applies, or fill the list. It holds up to 20 entries, and each one is a string agent ID, an object `{type: "agent", id, version?}`, or `{type: "self"}`.

```json
"subagents": {
  "type": "enabled",
  "predefined_agents": ["agent_abc123"],
  "inline_agents": { "type": "disabled" }
}
```

**Other things to check in the same field.** The full shape is `{type: "multiagent_20261001", workflows?, subagents?, advisor?}`, and every member is set with `{"type": "enabled"}` or `{"type": "disabled"}`. Leaving out `workflows` or `subagents` keeps them on, because both default to enabled. The `advisor` member is off unless enabled, and enabling it requires a `model`. If a retrieved agent shows a `multiagent` type of `coordinator`, that is the older type, which an existing agent can still have.